**Cutting latency in Claude tool calling**

Lower latency in a tool-using Claude application can come from shortening the exchange. When independent operations, such as two reminders, travel together, the conversation needs three parts: the user's request, a single Claude response that lists the tool invocations, and a follow-up message carrying every result. The application becomes more efficient than one that trades messages for each tool call. The Claude Academy course "Claude with Google Cloud's Vertex AI" reaches this flow with a workaround called the batch tool, which accepts a list of other tool calls.